**In the Anthropic Python SDK, how do I send a system prompt on just the final turn and then print which thinking blocks got dropped?**

Pass `anthropic.omit` for `system` on the other turns. Use the beta Messages method with `"drop_block"` and the `thinking-binding-controls-2026-08-01` beta, and append each `response.content` as the assistant message so the thinking blocks go back:

```python
import anthropic

client = anthropic.Anthropic()
user_turns = [
    "How many positive integers below 500 have exactly 6 positive divisors?",
    "How many have exactly 8?",
    "How many have exactly 10?",
]

messages = []
for turn, user_turn in enumerate(user_turns, start=1):
    messages.append({"role": "user", "content": user_turn})
    response = client.beta.messages.create(
        model="claude-opus-5-6",
        max_tokens=16000,
        thinking={
            "type": "adaptive",
            "block_binding": {"prefix_mismatch_behavior": "drop_block"},
        },
        system="Answer briefly." if turn == len(user_turns) else anthropic.omit,
        messages=messages,
        betas=["thinking-binding-controls-2026-08-01"],
    )
    messages.append({"role": "assistant", "content": response.content})
    entries = response.input_transformations or []
    for entry in entries:
        if entry.type == "thinking_dropped":
            print(entry.type, entry.path, entry.reason)
```

The late system prompt changes the prefix, the content before earlier thinking blocks, so this loop tests prefix check failures on `claude-opus-5-6`.